**Order of the model check and the prefix check**

The model check is the first of two tests that the Claude API applies to a replayed `thinking` block under preserved thinking. It asks whether the current model reads blocks from the model that produced this one. The prefix check, which looks for changes to earlier content, comes second. A block that an older model cannot read is dropped at the first step and never judged for prefix changes. A request that switches down to such a model and also edits earlier content therefore reports only `model_binding_mismatch`, even with `prefix_mismatch_behavior` in `"error"` mode.